**Continuing a local Claude Code session from a phone**

You started Claude Code on your computer and now want to carry on from a browser or your phone, with the code still executing on that computer and the files staying there. A cloud session doesn't fit, because it runs in a cloud sandbox. What you need moves only the interface, reached via claude.ai, and the feature that does so is Remote Control.